# Design note: where an MCP App with app tools keeps its state

**Context.** Our MCP App shows a shopping list in Claude. Its view, one rendered instance of the UI, registers an app tool named `add_item` that Claude calls to add an entry to the list on screen. This note records three decisions that follow from how Claude reaches views.

**Decision 1: ship as a remote connector.** Claude calls app tools only for views that come from a remote connector. If we ran the server locally, for instance through the Claude Desktop configuration file, Claude wouldn't call the view's tools at all.

**Decision 2: keep the list on the MCP server.** Each time a view loads again it begins from our HTML, so entries that exist only in the view's script or markup are not kept. We store the list on the server. The view can call our own server's tools with `app.callServerTool`, and the user sees no approval prompt for those calls.

**Decision 3: expect undelivered calls.** A call to `add_item` needs the view to be loaded in the Claude page that the user currently has open. Otherwise the call is never sent, and Claude gets an error result explaining that the view isn't loaded. Because the call doesn't reach the view, the tool's code can't record that request.

**Related constraints.** A conversation can hold two views of the app, and each of Claude's calls reaches only one, so `add_item` changes only its own view's state. App tools also aren't available in every organization or conversation, so the list must remain usable without them.